**Domain restricted sharing and Anthropic's service account**

Domain restricted sharing, enforced through `constraints/iam.allowedPolicyMemberDomains`, stops a Google Cloud organization from granting Anthropic's service account access to a Cloud KMS key. That grant is a required step in setting up customer-managed encryption keys (CMEK) for Claude. Either of two fixes clears the block: adding a project-level exception, or allowing Anthropic's Cloud Identity customer ID. The ID is obtained by contacting Anthropic.